**Q: Our Google Cloud project sits inside a VPC Service Controls perimeter, and we filter by IP. What has to change so Anthropic can reach an EFS bucket?**

The perimeter needs an ingress rule. For customer-owned storage in Enterprise Frontier Safeguards (EFS, in beta), where Sealed Safety Data goes to a bucket in your own cloud account, that rule must admit Anthropic's accounts to `storage.googleapis.com`, and it must do so from any source. Those accounts are the seven `anthropic-efs-*` service accounts at `anthropic-storage-us.iam.gserviceaccount.com`.

Your IP filtering must not reach Anthropic's accounts, and the same holds for any IAM deny policy. Check all three while reviewing organization policies, which is the step that comes before creating and testing the bucket.